**Making agents and session history last across restarts**

For agents, sessions, and session history to outlive a restart of a self-hosted Claude Managed Agents server, they need a home outside the server's memory. A default installation doesn't have one, so everything of that kind is wiped when the server restarts. The missing piece is a database, which you set up and run as part of the self-hosted deployment. With one in place, it holds the agents, the sessions, and their history.